A computer science student adds Zoom meetings to her Windows capstone project. She writes only the two callbacks that she plans to use, skips the rest, and the build stops before anything runs.

The Virtual Method Implementation Guide in the partner-built Zoom plugin, part of Anthropic's knowledge-work-plugins repository, explains the cause. According to the guide, the Zoom SDK requires a class to implement all pure virtual methods of its C++ interface classes, meaning the methods marked `= 0` in the headers. Platform-specific ones count too. Leaving out even a single method produces abstract class errors at compile time.

Her fix is to define every method, including those she has no use for. The guide accepts an empty stub for these:

```cpp
void AuthServiceEventListener::onLogout() {
    // We're not using user login, so this never fires
    // Empty implementation is fine
}
```